**Daemon or manual relay: two ways to deliver build output in the Claude Code Migration Kit**

In the survey build step (Step 4) of Anthropic's Claude Code Migration Kit, fixers are fanned out per module slice and denied the compiler. They patch code using only the error text and the source, so the build output has to reach them some other way. The prompt `prompts/05-survey-build.md` calls this the transport and offers two options.

*The preferred option* is `scripts/build_daemon.sh`, acting as referee. The human starts it once:

```
./build_daemon.sh --cmd "[build command]"
```

Whenever the tree changes, the daemon runs the build again, and each round's output is saved as `migration/build-output-rN.txt`. The daemon that owns the build is the only process that reruns the survey build, once per round, to produce the next queue of errors. Rounds continue until none are left.

*The fallback* needs no setup. Each round, the human runs the build personally:

```
[build command] 2>&1 | tee migration/build-output-rN.txt
```

Here `[build command]` is the prompt's placeholder for the project's own build command. For the fixers, nothing changes between the two options: the prompt describes the fallback as "same files, same contract", so they consume numbered output files either way.

What differs is the human's workload. The daemon takes one launch, while the fallback takes one manual run per round. The prompt reports that an earlier run, Run 3, carried out this step with the human relaying every build by hand, and judges that arrangement "fine for 2 rounds, not for 50."